`federation_rule_id` is the only path parameter of the Claude API's beta List Federation Rule Workspaces endpoint. It is a string holding the ID of a federation rule, and it determines whose workspace enablements come back. The value sits between `federation_rules` and `workspaces` in the URL:

```
GET /v1/organizations/federation_rules/{federation_rule_id}/workspaces
```

Requests also need an OAuth access token with the `org:admin` scope.